A `{"type": "self"}` entry in a Claude Managed Agents (beta) roster allows the coordinator, the agent that delegates work in a multiagent session, to spawn copies of itself. The coordinator gives each copy a self-contained sub-task and then combines the reports that come back. Every copy runs with the coordinator's model, system prompt and tools. One capability is removed: a copy has no ability to delegate further.